# Q&A: Zoom meeting URLs and Meeting SDK joining in the Zoom plugin for Claude

**I keep mixing up Zoom meeting links and the SDK for embedding meetings. Does the Zoom plugin for Claude cover that?**

Yes. The Zoom plugin is a partner-built Claude plugin for planning, building and debugging Zoom integrations, kept in Anthropic's `anthropics/knowledge-work-plugins` GitHub repository. Its REST API skill has a concept page titled "Meeting URLs vs Meeting SDK Joining". That page describes a pattern of confusion seen on forums and quotes three questions that show it: "How do I generate a Zoom meeting URL server-side?", "How do I join a meeting via API?" and "Can I use `join_url` with Meeting SDK?" It answers them by separating what the Zoom REST API returns from what the Zoom Meeting SDK uses.

---

**Created a meeting through Zoom's REST API. What comes back?**

Typically three values, according to the REST API skill in the Zoom plugin for Claude:

- `join_url`, a link for participants
- `start_url`, a link for the host
- `id`, the meeting number that identifies the meeting

The skill says "typically", so the list describes the usual response to a meeting-creation call. The two URLs serve different people and should be kept distinct. The `id` is the value that carries over to the Zoom Meeting SDK, since Meeting SDK integrations generally take the meeting id as `meetingNumber`.

---

**I'm new to this, so let me check. After my backend makes a Zoom meeting, the link I hand to attendees is the one called `join_url`, right?**

That's correct. The REST API skill in the Zoom plugin for Claude describes `join_url`, one of the values typically returned when a meeting is created through the Zoom REST API, as the link for participants. They use it to join with Zoom clients or through web join links. The other URL in the response, `start_url`, is meant for the host. One limit is worth knowing: the skill says you usually don't pass `join_url` to the Zoom Meeting SDK, which works from the meeting number and a signature.

---

**We were planning to send `start_url` to everyone on the invite and store it for good. Isn't it just another way into the same Zoom meeting?**

No, it has a different audience. The REST API skill in the Zoom plugin for Claude says that `start_url`, which the Zoom REST API typically returns when a meeting is created, is for the host. The skill adds two cautions: the link is often time-limited, and it is tied to the host context. A stored copy may therefore stop working, and it isn't the link intended for invitees. Participants get `join_url`, which lets them join using Zoom clients or web join links.

---

**I've built against Zoom's REST API for years but have never embedded a meeting. What inputs does the Meeting SDK want?**

The Zoom Meeting SDK is the surface for embed, join and start flows. According to the REST API skill in the Zoom plugin for Claude, Meeting SDK integrations generally use four inputs:

- `meetingNumber`, which is the meeting id
- a Meeting SDK signature, generated server-side
- `role`, where 0 means join and 1 means start
- the passcode, if the meeting requires one

The signature is produced on your server, and the passcode is the conditional item in the list. Neither `join_url` nor `start_url` from the REST API response appears among these inputs.

---

**In Zoom's Meeting SDK, I have it in my notes that `role` 0 joins and `role` 1 starts. Did I get them the right way round?**

Your notes are right. The REST API skill in the Zoom plugin for Claude gives `role` as 0 for joining a meeting and 1 for starting it. So an integration that embeds Zoom in order to join a meeting uses 0, while one that starts the meeting uses 1. The skill lists `role` among the values that Meeting SDK integrations generally use, alongside `meetingNumber` (the meeting id), a Meeting SDK signature generated server-side, and the passcode when one is required.

---

**So I made a meeting with Zoom's REST API, got a nice link back, and figured I'd just pass that `join_url` into the Meeting SDK to embed it. That works, doesn't it?**

Usually not. The REST API skill in the Zoom plugin for Claude says that you usually do not "feed join_url into Meeting SDK". The `join_url` is for participants joining with Zoom clients or web join links. The Meeting SDK works from the meeting number plus the SDK signature. In practice, take the meeting number (the `id` returned when the meeting was created), use it as `meetingNumber`, and pair it with a Meeting SDK signature generated server-side. Integrations generally also supply `role` and, if required, the passcode.

---

**How do I get my app or bot into a Zoom call with an API request?**

The Zoom REST API can't do that step, because it does not "join" a meeting as a client. That is the clarification given by the REST API skill in the Zoom plugin for Claude. For an embedded or automated participant, the skill says you are typically looking at one of two routes. The first is the Meeting SDK, with its embed, join and start flows. The second is a bot-style pattern, using either the Linux Meeting SDK or RTMS for media access. Which route fits depends on the end goal.